A translation bureau is moving offices, and the new building has different outbound network addresses. Its systems developer keeps the approved addresses in a config repository and retypes them into Claude's settings by hand.

The Admin API can take over. On December 9, 2026, it added a beta capability to read and replace an organization's IP allowlist, for both Claude Console organizations and Claude Enterprise (claude.ai) organizations. The two operations are read and replace, so a sensible script reads the current allowlist, compares it with the repository, and replaces it with the full intended list. The capability has its own credentials, beta header, and limits, which the developer checks before writing the script.

On the same day, Security center left beta for Claude Enterprise organizations.